**Re-reading a file with no changes on older Claude Code versions (Python Agent SDK)**

On Claude Code versions before v2.1.317, reading a file again within a session returned no content if nothing in it had changed since Claude's last read. The `Read` tool marked such results with type `"file_unchanged"` and supplied just the path in `file.filePath`. Some earlier copies came from a memory file or CLAUDE.md loaded at startup instead of from a Read call, and those results carried `"seeded"` in the `source` key.

```python
# output is the Read tool's output dict
if output["type"] == "file_unchanged":
    print(output["file"]["filePath"], output.get("source"))
```